Long support chats that carry lengthy instructions or a user's uploaded file send much of the same input to Claude on every turn, adding cost and delay. Coding agents face a similar pattern, because each tool call or round of code changes typically means another API call. Both workloads can cut the overhead by letting the Claude API resume from a stored prefix of the prompt, a feature named prompt caching, which the Messages API enables through `cache_control`.